# How setup changes the `oss-review` skill: a comparison

The `oss-review` skill in the `ip-legal` plugin of Anthropic's claude-for-legal repository checks open source license compliance. It is called as `/ip-legal:oss-review` with a manifest or SBOM (software bill of materials) path, a package name such as `redis`, a repo path, or pasted text, and a repo root scans all manifests. Three parts of the setup alter what happens.

| Setup item | One state | Other state |
|---|---|---|
| Practice profile at `~/.claude/plugins/config/claude-for-legal/ip-legal/CLAUDE.md` | Filled in: Claude loads it first | Placeholders present: Claude stops and has the user run `/ip-legal:cold-start-interview` |
| Ticketing connector | Jira, Linear or Asana connected: the skill can monitor incoming OSS requests, respond in the ticket, and track clearance status across requests | None: the user pastes the ticket or describes the request, handled one at a time |
| Matter workspaces | Enabled: matter-specific context is used | Disabled (`✗`, the default for in-house users): practice-level context is used |

An OSS policy that the profile points to becomes the source of truth for accepted, review and banned licenses on that team.

In-ticket responses can flag incomplete info, ask for the repo link, and return the license-family classification. `CONNECTORS.md` at the repo root explains how to add a ticketing connector.

With workspaces enabled but no active matter, Claude asks the user to run `/ip-legal:matter-workspace switch <slug>` or say `practice-level`. An active matter's `matter.md` is loaded, and outputs are written to `~/.claude/plugins/config/claude-for-legal/ip-legal/matters/<matter-slug>/`. Another matter's files are never read unless `Cross-matter context` is `on`.